**Building a dashboard of connectors and pending requests**

A Claude Enterprise dashboard that displays connectors and the requests for them needs read access to both. Since December 9, 2026, a Compliance Access Key carrying `read:compliance_org_data` has provided it. To show what Enterprise Admin API keys approved, denied, or blocked, pull those records from the Activity Feed. The connector data itself comes from the Admin API's Connectors API, which is in beta.